**Flags passed to the tunnel setup component's `init`**

`init` is the command run by the setup component of MCP tunnels, a Claude Platform research preview. After authenticating through Workload Identity Federation, the component fetches the tunnel token, generates a CA and a server certificate, and registers the CA with Anthropic. The reference Docker Compose file gives it three flags: the API address, an output location of `/data`, and a token version of 1.

```yaml
entrypoint: ["/setup"]
command:
  - init
  - --api-url=https://api.anthropic.com
  - --output=dir:/data
  - --token-version=1
```